Auto mode in Claude Code has a separate classifier model review most actions before they execute, and that classifier lets everyday work pass. Routine actions it waves through include local edits in the project, installing dependencies from the project's lock file, and read-only requests. Its attention goes to actions that escalate beyond the user's request. The allow list may change, since auto mode's guardrails are still evolving.